**Q: We lock down KMS and regions pretty tightly in Google Cloud. What has to be permitted for Anthropic's EFS storage setup?**

Three organization policies cover keys and location for Enterprise Frontier Safeguards (EFS, in beta) customer-owned storage:

- **Protection level:** `constraints/cloudkms.allowedProtectionLevels` must allow `HSM`. The setup file creates an `HSM` Cloud KMS key to encrypt the bucket.
- **Key project:** `constraints/gcp.restrictCmekCryptoKeyProjects` must allow the project that holds the bucket.
- **Location:** `constraints/gcp.resourceLocations` must allow the bucket's region. If you keep the Claude Console's default, that region is `us-east5`.

Check all three before you apply the Terraform file from the Claude Console, and give any policy change up to 15 minutes to take effect.